# Troubleshooting Claude Code: the task didn't resume after a usage limit

Automatic continue is the Claude Code behavior (v2.1.234 or later, on by default in interactive sessions signed in with a claude.ai subscription) that waits out a claude.ai usage limit in the open session and then resumes the task. Match what you see to one of these cases.

**The first line reads `Your usage limit has reset`.**
Your computer was asleep for longer than about 30 minutes, and the reset happened during that sleep. Press `Enter` to go on. A briefer sleep needs no action, nor does one that ended ahead of the reset, since Claude Code continues by itself in both cases.

**You bought credits or upgraded in a browser, and the session is still waiting.**
Claude Code doesn't check for restored usage after a purchase or upgrade you make in a browser on your own. It does check when you finish adding usage credits through `/usage-credits`, sign back in after `/upgrade`, or change models with `/model`, and it continues immediately if usage is available.

**You took one of those three actions under `opusplan`, and nothing resumed.**
With `opusplan`, or any other model setting that runs plan mode on a different model, Claude Code holds until the reset instead of continuing early.

**You see `Automatic continue stopped after repeated usage-limit hits`.**
Three automatic continuations is the maximum. The same cap applies to a `/goal` or a session-scoped scheduled task that stretches over several reset windows. Decide the next step from this menu:

```
/rate-limit-options
```

Choosing a wait there, or sending another prompt, starts the count over.